Zero errors and a success result are the pass condition for formula validation of a finished Leveraged Buyout (LBO) spreadsheet under the instructions Anthropic publishes for Claude. The check consists of one script run against the workbook:

```bash
python /mnt/skills/public/xlsx/recalc.py model.xlsx
```

This step is the first item in the post-completion verification checklist of the lbo-model skill, which ships in the model-builder plugin of the anthropics/financial-services repository on GitHub.